**Three restrictive phrases to look for in review prompts**

"Don't nitpick," "be conservative" and "only report high-severity issues" are instructions that narrow what a code reviewer reports. Claude Sonnet 5 might honor them more faithfully than earlier models did. The investigation can go just as deep, yet a smaller portion of it ends up as reported findings. Lower-severity bugs are the ones most affected, so a review prompt for Claude Sonnet 5 deserves a check for this sort of wording.